Every morning, an account executive loses the first part of his day to reading company websites and news before he sends a single email. His manager asks whether any tool has a record of cutting that time while also producing better outreach.

One documented example is Tome's AI sales assistant, which runs on Claude. According to Anthropic's case study of Tome, the assistant enables sales reps to do three things: save hours researching accounts daily, improve conversion rates for emails and calls, and generate more qualified pipeline, the set of prospective deals a team is working on. These gains come from Claude quickly synthesizing large amounts of information about target accounts and surfacing their strategic insights. The case study states the results in these terms and gives no percentages.